A `404` from `GET /v1/organizations/connector_request_blocks/{directory_connector_id}` that looks as though the endpoint does not exist can come from a missing beta header. Get Connector Request Block, part of the Claude API's beta Connectors API for Claude Enterprise organizations, answers that way to any call sent without it. A connector that is not blocked also gives `404`, and the API is closed to Claude Platform (Claude Console) organizations and those with HIPAA readiness enabled. The header required on each call is:

```
anthropic-beta: ce-connectors-2026-09-16
```